A language school wants its teachers shown large during Zoom lessons, with students small. Tomasz, the school's developer, wonders how many drawing methods he has to learn.

For this layout the answer is two. The Immersive Experiences guide in the Zoom plugin for Claude, in Anthropic's `knowledge-work-plugins` repository, lists four patterns for the Zoom Layers API, the API for custom meeting video layouts, whose key APIs are `drawParticipant` and `drawImage`:

- Podcast layout: 2-3 hosts with a custom background.
- Talk show: a large host plus a row of guests.
- Classroom: a prominent teacher plus student thumbnails.
- Branded meeting: a company background plus participant positions.

Tomasz's request is the classroom pattern. In the guide's architecture, `drawParticipant()` positions the people and `drawImage()` draws the background, so the same pair would serve him if the school later asked for a talk show.